**Q: I heard UST was putting around 20,000 people through Claude training, and not just developers. True?**

Yes. The UST case study on claude.com reported that UST was training 20,000 of its associates on Claude worldwide. The group spans engineers, architects, consultants, and industry specialists, so it reaches well beyond developers. The case study also said that UST was building specialized teams to deploy Claude for its clients. UST is a global digital transformation company that builds and runs technology for banks, telecoms, healthcare organizations, and manufacturers, and it embeds Claude in client systems such as UST CarePath, UST IntelliOps, and UST FinX.